On the Claude API, the bare names "opus" and "sonnet" each stand for one model. "Opus" is Claude Opus 5.6, called with the model ID `claude-opus-5-6`, and "sonnet" is Claude Sonnet 5.6, called with `claude-sonnet-5-6`. Spelling the version out changes nothing: a developer who types "opus 5.6" or "sonnet 5.6" receives those same two IDs.